**I've been searching the event logs of a Claude Managed Agents workflow run for the value each thread handed back to the workflow. Where is it stored?**

Not in any event. In Claude Managed Agents (beta), a workflow is a program that the primary thread's agent writes and the server runs, and no event records the result that a run thread returned to it.

What you can observe is completion. When a run thread is done, its `session.thread_status_terminated` event appears on the primary thread's stream at `/v1/sessions/{session_id}/events/stream`. Use that as the signal that the thread finished. The thread's own events still let you examine the agent's reasoning and tool calls along the way.